# Change ticket: route a Claude Enterprise MCP tunnel through the new forward proxy

**Background.** Outbound traffic from the tunnel host will go through `proxy.example.corp:3128`. The MCP tunnel runs on Docker Compose, and the team built a `tunnel-client` image for the forward proxy. A network without a forward proxy needs none of these edits.

**Edit 1: `tunnel-client`.** The service already has an `environment` key, so one line is added:

```yaml
    environment:
      TUNNEL_ID: ${TUNNEL_ID:?}
      HTTPS_PROXY: http://proxy.example.corp:3128
```

**Edit 2: `setup`.** This service has no `environment` key in the reference file, so the key is created:

```yaml
    environment:
      HTTPS_PROXY: http://proxy.example.corp:3128
```

An install that deleted `setup` to use its own server certificate omits this edit.

**Edit 3: `.env`.** The built image is referenced by repository and digest:

```
TUNNEL_CLIENT_IMAGE=<repository>@<digest>
```

Had the team built `tunnel-gateway` as well, it would go in `PROXY_IMAGE` in the same form. Sign in to the registry on every host.

**Out of scope.**
- `mcp-proxy` receives no forward proxy setting. The address goes to `tunnel-client` and `setup` only.
- `HTTP_PROXY` is left unset.
- `NO_PROXY` isn't needed, since the forward proxy carries only the connections to Anthropic.

**Reviewer notes.** Confirm that the address starts with `http://`, even though the variable is named `HTTPS_PROXY`. The network team's default policy asks for credentials at the forward proxy, so this ticket requests a rule that admits the tunnel stack without them, which is the preferred arrangement.